**My terminal session isn't a cloud session? How do I reach it from my phone?**

*I started Claude Code in my terminal at work and figured it was "in the cloud" anyway, so I could pick it up from another device.*

What you started is a local session. Claude Code sessions in a terminal, in an IDE, or in the Desktop app with **Local** selected all count as local. A cloud session is different: it runs on cloud infrastructure instead of your machine. You don't need to start over in the cloud just to get access, though. Remote Control is the feature for reaching a local Claude Code session from another device.